**No more refreshing the checks page**

Kwame contributes to an open source charting library. After opening a pull request, he keeps a browser tab on the automated checks and reloads it every few minutes. When one fails, he copies the error back to Claude and asks for a repair.

Pull request tracking in Claude Code Desktop, the Code tab of the Claude desktop app, covers that loop. After a pull request (PR) is opened, Claude Code monitors the CI check results, meaning the outcomes of the continuous integration checks that run on the PR. It can also automatically fix failures. For Kwame, both the watching and the repair of a failing check can happen in the app, so he can turn to his next task. The Code tab is available with a Pro, Max, Ultra, Team, or Enterprise subscription.